**Letting three bike mechanics try a repair-quote tool first**

Nobody outside the workshop has touched the repair-quote tool yet. Its developer built it on Claude Platform OAuth and has just placed a "Link your Claude organization" button on the settings page. He wants three mechanics he knows to click through the flow before he announces anything, and he wonders how to treat them as trial participants.

His app uses Linked billing, a Claude Platform OAuth feature with its own button, and a Linked billing app is tested by adding test users to it. The three mechanics are the people to add as test users. Publishing the app is a separate action from adding them.

One caution applies to the whole trial. Claude Platform OAuth is a Beta Service, meaning prerelease software. Its endpoints, parameters, and behavior can change during the beta, and it might not be suitable for production use.